A public library's reference chatbot updates its standing instructions once a patron picks a branch. The prototype worked on the Claude API, but the production build goes through Amazon Bedrock's Converse API, where the added instructions are not accepted.

The technique is a mid-conversation system message: a system message sent after the conversation has begun. It is generally available on the Claude API, Claude Platform on AWS, Amazon Bedrock, Google Cloud Vertex AI and Microsoft Foundry, on supported models such as Claude Opus 5.5 (Claude Sonnet 5 is not among them). Bedrock carries two exceptions. Its Converse API takes no mid-conversation system messages on any model. Its InvokeModel API takes them on fewer models, leaving out ARN-versioned models and older Mythos models.

The library's developer has to leave Converse, and if she picks InvokeModel, she has to avoid those excluded models.